An operations coordinator at a design agency keeps a spreadsheet recording which client and environment each Claude project belongs to. The sheet drifts out of date whenever someone adds a project without telling her.

Those labels can live on the Workspace itself. The Claude API's Create Workspace endpoint (`POST /v1/organizations/workspaces`) accepts an optional `tags` parameter, which holds user-defined tags as string key-value pairs.

```json
{
  "name": "Bakery Rebrand",
  "tags": {
    "client": "northside-bakery",
    "environment": "staging",
    "phase": "2"
  }
}
```

Values are strings, so the phase number is written as `"2"` in quotes. Keys have one restriction: they may not begin with `anthropic`, which rules out a key such as `anthropic_owner`. The Workspace object that the endpoint returns includes the `tags` map, so the agency's script can read the labels back from the response.